An Azure subscription can meet every condition for handling protected health information (PHI) with Claude in Microsoft Foundry and still have one kind of session where PHI must not appear. The conditions are a Business Associate Agreement (BAA) with Anthropic, the HIPAA configuration on the subscription, and, for deployments hosted on Azure, a BAA with Microsoft. They make the service eligible for HIPAA readiness, but that arrangement leaves out Claude Code through Microsoft Foundry. Keep PHI out of those Claude Code sessions.